An office manager at an architecture firm keeps drawings, contracts and invoices on the firm's Files.com site. She already uses Claude to draft letters and wonders whether it can reach those documents without her downloading each one and pasting it into a chat.

Files.com has a listing in the Claude marketplace under the tagline "The Secure File Orchestration Platform". The listing offers an MCP connector, an add-on that gives Claude a set of tools, and says this connector "brings your Files.com site into Claude." The marketplace page has an "Add to Claude" button for setting it up. Once she connects her Files.com account, Claude can work with the firm's site through tools such as Find_File and Create_Folder, limited to the files and folders her account is authorized to use.